**First time batching with Claude. I printed the response from the create call and can't find Claude's reply anywhere in it. Which field has the text?**

None of them does. Creating a batch with the Message Batches API returns a description of the batch itself, because the requests are processed asynchronously afterward. For a batch of two requests, the relevant fields start out like this:

```json
{
  "processing_status": "in_progress",
  "request_counts": {
    "processing": 2,
    "succeeded": 0,
    "errored": 0,
    "canceled": 0,
    "expired": 0
  },
  "ended_at": null,
  "cancel_initiated_at": null,
  "results_url": null
}
```

Both requests are counted under `processing`, and the other four counters are 0. `results_url`, `ended_at` and `cancel_initiated_at` are all `null` at this point. Poll the batch until `processing_status` changes from `in_progress` to `ended`, which means every request has finished processing and the results are ready.